**Q: How did the simplified conformance test for MCP SDKs work in practice? What runs against what?**

Two pieces were involved in the design from SEP-1730, the Model Context Protocol (MCP) SDK tiering proposal created on 2025-10-29. Each SDK has an Example Server, similar to the Everything Server in the `modelcontextprotocol/servers` repository. A Conformance Test Client, which holds the test cases, then runs against that server.

The example test cases were:

- Execute a "hello world" tool
- Get a prompt
- Get a completion
- Get a resource template
- Receive notifications

That list was given as examples, not as the full suite. The simplified approach was meant for the initial version of tiering, while comprehensive conformance testing was being developed. SEP-1730 has Final status and is a historical record.